To test a seating-plan feature offline, a developer at a concert ticketing startup needs a realistic fake colleague. Her first draft gives the person an array of roles and a `created` date, both guessed.

The Admin API returns a Claude Enterprise (claude.ai) member in this shape, which makes a better fixture:

```json
{
  "type": "user",
  "id": "user_01AbCdEfGhIjKlMnOpQrSt",
  "email": "jane@example.com",
  "name": "Jane Smith",
  "role": "user",
  "added_at": "2026-06-12T09:14:03Z"
}
```

The timestamp is called `added_at`, and `role` is a single value because every member has exactly one organization role. Five values are possible: `user` (a standard member), `managed`, `owner`, `membership_admin` and `primary_owner`. A fixture for each of them covers every role that a read can return. Note that `"type": "user"` names the kind of record and is separate from the `user` role.